To trim the bill for a grocery delivery support bot, a team turned off Claude Opus 5's thinking. Since then, the occasional reply shows stray XML tags or a tool call typed out as plain text. They are drafting filters to scrub the replies.

Both artifacts can occasionally appear when Claude Opus 5 runs with thinking disabled. The primary mitigation for both is to keep thinking enabled, which is the model's default, and to control token cost with a lower effort level. Effort is the parameter that governs how much the model thinks. For most tasks, thinking enabled at `low` effort performs better than thinking disabled at similar cost.

The team should drop `thinking: {"type": "disabled"}` from the request and lower effort, trying `low` and checking quality on their own evals.